**`algorithm` decides how a checkpoint signature is checked**

`algorithm`, present on every `log_keys` entry of the beta Access Transparency transparency log (Compliance API), tells a verifier what form a checkpoint signature takes. The note body is the signed text of the checkpoint.

* `ecdsa_p256_sha256`: an ECDSA P-256 signature in ASN.1 DER, computed over the SHA-256 of the note body.
* `ml_dsa_65`: an ML-DSA-65 signature (FIPS 204) over the note body, using an empty context string.

When the value names an algorithm the verifier does not support, the verifier skips that entry.